The random app installation identifier found in Claude Desktop crash reports and product analytics also travels with usage counts. Alongside it go a random conversation identifier, the date and time, the model identifier, the tab (`cowork`, for example), an estimated cost, and one session for each conversation in the Claude or Code tab. Tokens are split by conversation and model into input, output, cache read, and cache write. App and system details look like `1.49585.0`, `darwin`, `24.6.0`, `arm64`, and `claude-desktop`. Nothing else is included in the usage report that third-party (Desktop 3P) deployments send once usage analytics is on.